**Shell commands in the sandbox started asking for approval**

Priya, a backend developer, kept Claude Code's sandbox on so that test runs and build scripts went through while she reviewed pull requests. After an update, those same commands stopped and asked for permission.

Claude Code 2.1.325 (November 13, 2026) changed the default: sandboxed Bash commands began following the normal permission flow. To keep them running without prompts, Priya sets `sandbox.autoAllowBashIfSandboxed: true` in her Claude Code settings.

The same release covered organizations whose managed settings turn the sandbox on. If that describes Priya's company, the value belongs with the administrator: to keep commands running without prompts, `sandbox.autoAllowBashIfSandboxed: true` has to be set in the highest-ranking managed source.